# Design note: thinking settings for an agent on the beta Claude Messages API

Our agent calls `POST /v1/messages` with `fallbacks`, which retries on a substitute model when the requested model declines for policy reasons. We send the `server-side-fallback-2026-07-01` beta header, and the fallback rules in this note apply with it.

**Decision 1: leave `thinking` out of fallback entries.** The attempt then uses the request's `thinking` whenever the fallback model supports that thinking `type`. We request `between_tools`. If the fallback model lacks it, the attempt switches to `disabled`, provided the model supports `disabled`.

**Decision 2: don't write `"thinking": null` as a placeholder.** A `null` selects the thinking `type` that the fallback model uses when a request leaves out `thinking`. That same type is chosen when the request sets no `thinking`, or when the model doesn't support the request's type and the `between_tools` exception above doesn't apply. The request's `thinking.display` still applies where the fallback model allows it.

**Decision 3: accept that effort depends on thinking.** With `output_config.effort` omitted from an entry, the request's level (`low`, `medium`, `high`, `xhigh` or `max`) carries over only if the fallback model supports it with the attempt's `thinking`. An unsupported level, a request without `effort`, or an entry with `effort` set to `null` each yield the fallback model's default effort.

**Decision 4: make thinking retention configurable.** The `clear_thinking_20251015` edit in `context_management` has a `keep` field that takes a `thinking_turns` count of recent assistant turns, the string `"all"`, or the object `{"type": "all"}`. We start with the object.

```json
{
  "thinking": {"type": "between_tools"},
  "output_config": {"effort": "high"},
  "context_management": {
    "edits": [{"type": "clear_thinking_20251015", "keep": {"type": "all"}}]
  },
  "fallbacks": [{"model": "<fallback-model>"}]
}
```